**Building an audit log for agent tool calls. Which fields record the permission decision, and do they only show up with `auto`?**

They aren't limited to `auto`. Under any permission policy in Claude Managed Agents (beta), the `agent.tool_use`, `agent.mcp_tool_use`, and `agent.custom_tool_use` events record the call's permission check in two fields. `evaluated_permission` holds the outcome, which is `"allow"`, `"ask"`, or `"deny"`. `evaluation` is an object whose `type` names the policy that produced that outcome.

Java and PHP spell the first field `evaluatedPermission`, while C# and Go use `EvaluatedPermission` and `Evaluation`. One platform exception affects custom tools: on Amazon Bedrock, an `agent.custom_tool_use` event includes `evaluated_permission` only if one of the agent's custom tools sets a `permission_policy`.